When an Agent Skill bundles a `*.py`, `*.sh` or `*.js` file, that file executes with full access to its environment. An enterprise reviewer therefore checks that what the script does matches its stated purpose, by executing it in a sandbox ahead of deployment and comparing the results with what the Skill's description claims. The risk tier assessment names this indicator code execution and gives it a High concern level.